**Comments, people and approvals in Wrike, reached from Claude**

To work with approvals in a Wrike workspace from Claude, there are `get_approvals` and `search_approvals`. For the workspace's users, the matching tools are `get_users` and `search_users`. Comments on items are handled by `create_item_comment` and `get_item_comments`. These six tools, two per area, come with the Wrike plugin for Claude, which lists 24 tools in total in the Claude marketplace.